**Demo went well, and my manager wants the Claude agent on a real browser tomorrow. Anything I must not skip?**

Two steps come before you run a driver for the beta SDK toolsets (Python or TypeScript) against any browser that isn't a throwaway one.

First, write a URL policy, a check that you configure and the SDK runs on `navigate` calls. Without a policy, the SDK checks no URL at all.

Second, look at the browser profile. It shouldn't be signed in to any account whose data or actions you wouldn't hand to Claude. If the profile you planned to use has such logins, switch to one that doesn't.